**Decision Guide: Output Guidelines, Process Steps or Both in a Claude Prompt**

A prompt for Claude can be made specific in two main ways. Output quality guidelines list the qualities that the response should have. Process steps spell out the specific steps for Claude to follow. The questions below help you decide which to write.

**Should the prompt have output quality guidelines?**
Almost always. They belong in nearly every prompt you write, because they work as a safety net for consistent, useful results.

**Should it also have process steps?**
Add step-by-step instructions when the problem is complex.

| Your task | Output guidelines | Process steps |
|---|---|---|
| Almost any prompt | Include | Add if the problem is complex |
| Troubleshooting a complex problem | Include | Include |
| Making a decision | Include | Include |
| Critical thinking | Include | Include |
| Anything where Claude should consider multiple angles | Include | Include |

**What does a complex case look like?**
Suppose you want Claude to explain why a sales team's performance dropped. Many causes are possible, and you do not want the analysis to focus on only one. The steps should take Claude through market metrics, industry changes, individual performance, organizational changes and customer feedback.

**Is it normal to use the two together?**
Yes, professional prompts often do. Each part has its own job: guidelines govern the output's format and content, and steps ensure that Claude reasons thoroughly about the problem before it answers. In the sales case, a guideline could ask for a one page decision report while the steps cover the five areas to examine. The pairing yields consistent results and confidence that the important factors were all considered.